**Incident retrospective: three status codes from one credential mix-up on Claude Platform**

*Summary.* A script that reads flagged messages through the Safety Cases API on Claude Platform failed with a 404, then a 401, then a 403 after it moved to a new machine.

*First failure, 404 on every read.* The new machine's shell exported `ANTHROPIC_API_KEY` with a Developer API key. That kind of key can't read flagged messages, and the API answers it with 404. Reading a flagged message on Claude Platform takes an access token for flagged messages. Because the variable held some other credential, the team cleared it:

```bash
unset ANTHROPIC_API_KEY
```

*Second failure, 401.* A 401 on a message read means that the credential is invalid, expired, or revoked, and the remedy is a new one. `ANTHROPIC_AUTH_TOKEN` still held an old token, so the team unset it and obtained a fresh access token for flagged messages.

```bash
unset ANTHROPIC_AUTH_TOKEN
```

*Third failure, 403.* The team checked the token's two requirements. It carried the `flagged_messages:read` scope, and the service account behind it had the admin role, so both passed. The remaining check was the network: the organization has an IP allowlist, and the new machine's address wasn't on it. Reads succeeded once they were sent from a listed address.

*Notes added to the team's procedure.*

- For a 403, or a 404 on every read, unset `ANTHROPIC_API_KEY` and `ANTHROPIC_AUTH_TOKEN` when they contain anything other than the access token for flagged messages.
- For a 401, replace the token and clear `ANTHROPIC_AUTH_TOKEN` if the old one is still in it.
- Before moving the script again, confirm that the destination address is on the IP allowlist.